Feng Park operates a heavily used Claude apps gateway and has two complaints. Checks against spending limits time out at peak hours, and he can't tie usage from Claude Desktop and Cowork back to a person's identity in the company's login system.

Both were addressed in Claude Code 2.1.274. The gateway's spend-limit check now takes one database round trip where it used to take four, so fewer checks time out on a busy gateway.

For identity, the telemetry that Claude Desktop and Cowork send through a Claude apps gateway now includes `enduser.sub`. That attribute holds the IdP subject, the identifier assigned by the identity provider. After updating, Feng can look for `enduser.sub` in that telemetry to match records to users.